A study coordinator reading a draft sees "adults in reasonable health" as an entry rule and cannot tell which of her clinic's patients would qualify.

Step 2 of the clinical-trial-protocol skill, from Anthropic's anthropics/healthcare repository, has Claude write concrete criteria in Section 5.1. One age criterion gives a range together with a rationale for its limits, for example "Age ≥18 years and ≤75 years". One performance status criterion, a rating of how well the patient functions, names both a scale and a threshold; the examples given are "ECOG Performance Status 0-1" and "Karnofsky Performance Status ≥70%". If applicable, one more criterion sets a minimum life expectancy, such as "Life expectancy ≥6 months per investigator judgment". These values are examples, and the skill describes its output as a preliminary protocol that does not constitute FDA or IRB approval.